**Claude Code exits at startup after a sandboxing policy is deployed**

When Claude Code quits as soon as it starts on a native Windows computer, or on a Linux or WSL2 computer that is missing `bubblewrap` or `socat`, the organization's Bash sandboxing policy can be the cause. A missing package of either name is enough on Linux and WSL2. Administrators avoid this by getting computers ready ahead of deployment. The exit occurs when the managed policy has `true` for both `sandbox.enabled` and `sandbox.failIfUnavailable`.